**Why the API names one cause when a request has several**

Preserved thinking, available on models including Opus 5.5+, Sonnet 5.5+ and Claude Fable 5.2, requires that the system prompt, tools and messages preceding a `thinking` block come back to the Claude API as they were sent. When they differ, the response's diagnosis header explains the failure, but only partly: it states the cause for the first thinking block that failed. If the request contains more than one edit to the prefix already sent, the kind is reported as `multiple`, and the later edits go unnamed.

The complete list comes from `prefix_diff.py`, run on the first-break pair, meaning the two requests at which the conversation first breaks. It prints attribution lines. Each one describes a single edit and corresponds to a single place in the harness code:

```
system[0] changed at char 78
messages[0] (user) content[0] (text) changed
messages[2] (user) content[1] (text) removed
```

The first line reports a system prompt that differs between the requests. The second shows that the opening message was altered, and the third that a content block was dropped.

Stacked edits like these are the usual case in a harness that accumulated features over time. The work is then organized by attribution line instead of by break pattern. Rank the lines and give each its own diff. Separate diffs serve two purposes: a change that has to be undone comes out without disturbing the others, and a measured effect can be credited to exactly one change. Every diff is measured and then either kept or reverted.